**Calling `tool_result()` with a hand-built block**

`tool_result()` on a browser toolset driver accepts a `BetaToolUseBlock` that you construct yourself, which lets you try the driver without calling the API. The policies and `confirm` run as well. In this Anthropic Python SDK example, `browser` is your driver instance:

```py
from anthropic.types.beta import BetaToolUseBlock

result = browser.tool_result(
    BetaToolUseBlock(type="tool_use", id="toolu_1", toolset_name="browser", name="navigate", input={"url": "example.com"})
)
```